# Local Video, Peer Video and the Roster: A Comparison

The Vue 3 example in the Zoom plugin's Framework Integrations guide (anthropics/knowledge-work-plugins, `partner-built/zoom-plugin`) updates the screen in three ways with the Zoom Video SDK, package `@zoom/videosdk`. They differ in what triggers them and in where the user ID comes from.

| Update | Trigger | Origin of user data | Main calls |
|---|---|---|---|
| Local video | Start Video button | `getCurrentUserInfo()` | `startVideo()`, `attachVideo()` |
| Peer video | `peer-video-state-change` | Event payload | `attachVideo()` or `detachVideo()` |
| Participants list | `user-added`, `user-removed`, `user-updated` | `getAllUser()` | Reassign the `participants` ref |

**Local video** begins with the user's own action. The stream starts first, and the client then supplies the ID to attach.

```typescript
await stream.value.startVideo();
const currentUser = client.value.getCurrentUserInfo();
const element = await stream.value.attachVideo(
  currentUser.userId,
  VideoQuality.Video_360P
);
videoContainer.value?.appendChild(element);
```

**Peer video** is driven by an event whose payload holds `action` and `userId`. Only the action `'Start'` attaches video, and every other value detaches it.

```typescript
if (payload.action === 'Start') {
  const element = await stream.value.attachVideo(
    payload.userId,
    VideoQuality.Video_360P
  );
  videoContainer.value.appendChild(element);
} else {
  await stream.value.detachVideo(payload.userId);
}
```

Both video paths request `VideoQuality.Video_360P` and append the returned element to the same container, the `videoContainer` ref.

**The participants list** involves no video elements. Whenever one of the three user events fires, the reactive list is replaced with the result of the client's `getAllUser()`, and the template redraws these rows:

```vue
<div v-for="p in participants" :key="p.userId">
  {{ p.displayName }} - {{ p.bVideoOn ? 'Video On' : 'Video Off' }}
</div>
```